**Q: I already live in Claude Code all day. What's the way to get a first agent going on Claude Managed Agents from there?**

Use the latest version of Claude Code, which has a built-in claude-api Skill for building with Claude Managed Agents. Anthropic says to get started by asking:

```
start onboarding for managed agents in Claude API
```

Claude Code isn't the only entry point. Anthropic also directs developers to the Managed Agents docs to learn more, to the Claude Console, and to the CLI that its announcement described as new, which can be used to deploy a first agent.